**Which header value pairs with `thinking.block_binding`? And if a proxy eats the header, is the setting simply ignored?**

The value is `thinking-binding-controls-2026-08-01`, a beta that travels in the Claude API's `anthropic-beta` header:

```
anthropic-beta: thinking-binding-controls-2026-08-01
```

The setting is not quietly ignored when the header goes missing. If a proxy removes the beta header and still forwards `thinking.block_binding`, the request gets a 400 error. This matters for Claude models with preserved thinking, where callers rely on the setting to choose `"drop_block"` when a kept turn's thinking fails the prefix check. Any library, proxy or gateway in the path should pass both the header and the setting along exactly as the caller sent them.